**What is `CountTokens`, and whose API is it?**

*I inherited a codebase that mentions `CountTokens` next to some Claude calls. Is that an Anthropic SDK method?*

`CountTokens` belongs to Amazon Bedrock. It is the API through which Messages API token counting, an estimate of a message's input tokens before sending, is offered on Amazon Bedrock (bedrock-runtime). Only four models are covered that way: Claude Opus 4.6, Claude Opus 4.5, Claude Sonnet 4.6 and Claude Haiku 4.5.

On the Claude API, the Anthropic Python SDK has its own method, `messages.count_tokens`, and all active models support it:

```python
import anthropic

client = anthropic.Anthropic()

response = client.messages.count_tokens(
    model="claude-opus-5-6",
    messages=[{"role": "user", "content": "Summarize this changelog."}],
)
print(response.json())
```

The response reports the total as `input_tokens`.